**Q: If I give Claude Code a screenshot of a layout bug, that's enough on its own, right?**

Not by Anthropic's advice. For UI issues, Anthropic's guide on scaling agentic coding says to take screenshots and also describe exactly what is wrong. Its example of a useful description is "the login button extends 20px beyond the container border on mobile screens," as opposed to "the button looks weird." The precise version names the element, the size of the error and the screens where it appears. For command-line tools, the guide advises sharing terminal outputs from before and after.